**`inline-tools-2026-09-15` paired with one `mcp-client` header (beta)**

`inline-tools-2026-09-15` is the beta header that, combined with an `mcp-client` header, lets a Claude Messages API conversation gain an MCP connector server partway through while the `tools` array stays unedited. The second header is `mcp-client-2026-09-15` or `mcp-client-2026-11-21`; a request carries one of the two and never both. Confirm that your platform accepts the one you choose. For example, in the Python SDK:

```python
betas=["inline-tools-2026-09-15", "mcp-client-2026-11-21"]
```